**Avoiding an endless rebuild loop**

Retry logic that rebuilds a server-held Claude conversation on every 404 can cycle forever if the Messages API can't store that conversation at all, which may happen when it is very large. The sign is a rebuild that is immediately followed by another failed follow-up with the code `thread_not_found`. At that point, drop the `thread` field and send the complete conversation statelessly. This is the fallback for message threads (beta) when a replay, the fresh create request, doesn't yield a thread that can be continued.